**The missing line in a ferry company's runbook**

An engineer is writing on-call instructions for a ferry operator's timetable assistant, which answers passenger questions through the Claude API. The entry for HTTP 500 reads "retry," and a colleague asks the obvious follow-up: what should the person on duty do when the retries have been failing for twenty minutes?

The next step is to open [status.anthropic.com](https://status.anthropic.com). A 500 Internal Server Error (`api_error`) comes from a temporary Anthropic service issue or from a bug in API processing, so the cause lies with Anthropic and not with the timetable data.

The runbook entry now has two steps in order:

1. Retry with exponential backoff, meaning progressively longer waits between attempts. The Anthropic SDKs handle this on their own, with a default of `max_retries=2`.
2. When 500 responses persist past those retries, check status.anthropic.com.